If test users can log in to a newly registered app with their Claude accounts but nobody else can, the app is behaving as designed. Access for other people comes after the developer publishes the app and Anthropic carries out a review. Until then, an app that uses Sign in with Claude (beta) is in its starting state, which is called testing.